A strategy analyst at a regional bank was preparing a briefing on how companies in different industries talk about building with AI. She wanted to find a talk from a Claude event in Tokyo where several named companies shared one stage.

The match on the Code w/ Claude 2026 Tokyo agenda was "Building AI-native across industries with NTT, Mizuho and Mercari". It was part of the Founder stage, one of the event's tracks alongside the Builder stage and the workshops, and it was listed for 10:00–10:30 Japan Standard Time (JST).

Each company in the title had one speaker. Takashi Ebihara represented NTT Inc, Tatsuto Fujii represented Mizuho Financial Group, Inc., and Carlos Donderis represented Mercari. The analyst recorded the title, stage, time and all three names in her briefing notes so that colleagues could identify the session.